The newest hire at a travel-itinerary builder is handed a ticket: hook up the storage that a cruise line will host, and perhaps the cruise line's encryption key too. Before booking time with the client, she wants to know which permissions the job takes.

On Claude Platform, setting up a customer's own bucket for Enterprise Frontier Safeguards (EFS) has a role requirement and an access requirement. The role is Organization Admin. The access is at the organization level: the vendor's organization must have access to EFS, and this should be checked in advance.

The key adds a third item. If the vendor registers the cruise line's key, its organization also needs access to customer-managed keys. If only the bucket is connected, that extra access isn't required. She should settle the key question first, then confirm that whoever does the setup is an Organization Admin.